A new user's session with an AI agent may produce misinformation, run unsafe code or take incorrect tool actions because it inherited context that someone else tainted. In multi-tenant environments where contexts are shared or reused, an attacker can plant such data through ordinary interactions and thereby affect later sessions. Anthropic's "Zero Trust for AI Agents" guide labels this threat shared context poisoning.